A solo developer maintains a plant-care app whose backend calls the Claude API from a dozen scattered files. She wants to move to Claude Fable 5.2, but before anything is touched she would like to see the size of the job.

The `/claude-api` command lets Claude help with this kind of code migration, and it can be asked for a report only. This prompt lists what would break and leaves the files unedited:

```text
/claude-api list what breaks moving to claude-fable-5-2. Don't edit code.
```

After reading the list and deciding to go ahead, she can have Claude migrate the existing project:

```text
/claude-api migrate this project to claude-fable-5-2
```

In both prompts, `claude-fable-5-2` is the model ID of Claude Fable 5.2, the target of the move.